### I consult for several clients with different Claude setups. Who do I email at each one to get the Compliance API enabled?

The right person depends on the organization type:

- **Claude Enterprise:** contact the primary owner, who enables the Compliance API for every linked organization at once.
- **Centralized Management:** a parent organization owner enables it.
- **Eligible standalone Claude Console organization** (one with no parent organization): an organization admin enables it.

For an Enterprise client, then, a single action by the primary owner covers all linked organizations. Clients that fit none of these three cases, including organizations with Enterprise Frontier Safeguards, should follow Anthropic's Compliance API setup instructions for their situation.